**`reply_mode` is a channel-only setting in the Claude Tag API**

`reply_mode` determines how Claude takes part in a Slack channel, and only a channel stores it. In the Claude Tag API (beta, Claude Enterprise organizations only), a workspace's JSON always holds `null` for it:

```json
{"reply_mode": null}
```

Any value other than `null` sent to a workspace returns `400`. The same status comes back when the target is a channel that can't store a reply mode, which can include one stored under an Enterprise Grid's ID.